**Q: What is `auth.claude.com`, and how does it know which Linked billing app is talking to it?**

It's Anthropic's authorization server for Claude Platform OAuth apps, including apps that use Linked billing, the Claude API beta in which customers pay for your product's Claude usage themselves. Your app names itself with its client ID, a value that starts with `clid_`. Copy it from the top of the app's page in the Claude Console.

Every request to `auth.claude.com` carries the client ID. That covers your back end's calls and also the browser redirect that sends a customer to the approval page. The client ID is public, so it doesn't prove where a request came from. A client assertion, a short-lived JWT from your identity provider, supplies that proof.